When maintainers of a Model Context Protocol (MCP) SDK label an issue and decide whether it is valid, they have met what the SDK tier requirements call issue triage, even if the issue is still unresolved. A separate deadline covers actual fixes, 7 days in Tier 1 and two weeks in Tier 2, and it applies to issues that carry the `P0` priority label. Those `P0` issues are what the tier requirements mean by a critical bug.